**Q: I was reading through claude-code-playground and wondered, could a pull request there include a little bot that commits updates to the repo by itself, or maybe just opens PRs for someone to review?**

A: Neither kind is allowed. The last item of the pre-flight checklist in the pull request template of Anthropic's anthropics/claude-code-playground repository reads: "No automation added that pushes to, or opens PRs against, the public repo". A bot that pushes commits to the public repository is excluded, and so is one that only opens pull requests against it. The item is one of seven checkboxes in `.github/pull_request_template.md`, which refers to `_template/PREFLIGHT.md` for the full checklist.